In Claude for commerce, an open-source blueprint for commerce agents built on Claude, the shopping agent is the one customers use inside your app, and it connects to your systems through a single backend interface. You write the implementation of that interface over six kinds of service: catalog, cart, preferences, order, policy, and fulfillment. The interface has a fixed limit on its reach, since none of its methods places an order and none of them moves money.